404 and 409 both concern a resource, and the Compliance API expects different handling for each. When a 404 Not Found message names a resource, that resource usually was deleted or never existed, so remove it from the queue; some 404s mean something else. A 409 Conflict means the request conflicts with the resource's current state. Resolve the conflict first, for example by detaching child resources, and then retry.